`compaction_control` is the parameter that turns on SDK-based automatic context compaction in the Claude Agent Python SDK (Anthropic SDK 0.74.1 or later, Python 3.11 or higher). It monitors token usage per turn. Once a configurable threshold is exceeded, it has the model write a summary, clears the conversation history and resumes from that summary alone. Long-running agentic workflows can therefore continue beyond the typical 200k token context limit. The Claude Cookbook tutorial "Automatic context compaction", published November 24, 2025, recommends server-side compaction instead for Opus 4.6, since it needs no SDK-level configuration.